**Whoever owns the key controls the encryption**

If key details that arrive for a customer actually point to someone else's AWS account, Google Cloud project or Azure tenant, that other party would control how the customer's data is encrypted. Anthropic runs no ownership check that would catch this. A platform on Claude Platform therefore verifies the account first, using records it already holds or a person it already trusts, and adds the key only after that. The step belongs to registering a customer's key for Enterprise Frontier Safeguards (EFS).